**Q: I'm new to TRES. Once the transaction story skill has fetched a transaction, which pieces of information does it pull out?**

The `tres-tx-story` skill in the TRES Finance plugin for Claude Code extracts a fixed set of top-level fields. `identifier` is the hash, and `platform` is the blockchain, such as ETHEREUM or SOLANA. `timestamp` gives the date and time, while `success` says whether the transaction succeeded. `decodedFunctionName` names the smart-contract function that was called. `fromAddress` and `toAddress` are the top-level sender and receiver, and `contract.contractName` is the smart contract involved, if there is one. The TRES classification label comes from `classification.activity` plus `.action`. Finally, `children[]` holds the sub-transactions, each one an individual token movement.